After rebuilding a coding agent for a content management system, a developer reads the traces and suspects a bug. Helper agents now run in the background, launches return instantly, and the main agent is free to continue. Yet in many runs Claude Fable 5.1 starts a helper and then simply waits for its answer.

That pattern is expected. Even when subagents (the helpers) are set up to run without blocking, a Claude Fable 5.1 lead agent still often waits for them. The time savings come from the runs in which it carries on with other work, and on coding tasks they appear as a lower average time to completion at similar quality, token usage, and cost. The developer can keep the setup as built and judge it by the average over many runs, since an individual trace may show the lead waiting.